The ip-legal `cold-start-interview` skill in Anthropic's claude-for-legal repository tells Claude to verify legal facts that users state during setup. When an answer contains a rule citation, statute number, case name, deadline, threshold, jurisdiction or registration number, and it is something Claude can sanity-check, the check happens before the fact goes into the configuration. A conflict with Claude's understanding or with a pasted document is raised with the user and tagged `[premise flagged — verify]`. The skill's stated reason is that a wrong fact written into CLAUDE.md propagates into every future output.